An animal shelter's adoption site writes pet profiles with Claude Sonnet 5, and the volunteer developer fears that a newer version will cost more than donations allow.

Per-token prices are identical across three Sonnets on the Claude API. Claude Sonnet 5, Claude Sonnet 5.5 (the previous Sonnet, still served) and Claude Sonnet 5.6 (the current Sonnet) each cost $2 per million tokens (MTok) of input and $10 per MTok of output. All three have a 1M context window and 128K max output. A month with 10M uncached input tokens and 2M output tokens costs $40 on any of them.

The single price that Claude Sonnet 5.5 changed from Claude Sonnet 5 is for cache reads, meaning input reused from the prompt cache. Those cost $0.10 per MTok on Claude Sonnet 5.5 and Claude Sonnet 5.6. Cache-read prices differ by model, so that figure should not be applied to others.